**Q: I keep seeing the word "artifact" in Claude. What does it actually mean?**

An artifact is work that Claude builds for you and keeps open in a panel beside your conversation. Ask for a document, a slide deck, a design, a spreadsheet, a whiteboard, a dashboard or an animation, and the result appears in that panel. Each artifact also has its own page and link, so you can share it with your team and collaborate on it directly in Claude.

The kinds available depend on your plan. Every plan, including Free, can make Claude Docs, Slides and Design. Paid plans (Pro, Max, Ultra, Team, Enterprise) add Claude Sheets and Claude Whiteboards, both in beta, and Claude Data for dashboards. Team and Enterprise add Claude Motion, also in beta.